Oksana builds an internal transcript viewer that re-sorts messages by timestamp and removes duplicates the same way. Some messages swap places, and others vanish.

The cause is how the Claude Compliance API endpoint `GET /v1/compliance/apps/sessions/local/{local_session_id}/messages` stamps its results. Its `data` array holds objects of type `compliance_local_session_message` in call order: oldest call first by default, newest call first with `order=desc`. Each has a `created_at` timestamp in RFC 3339 format, in UTC. All messages from one call carry that call's timestamp and follow each other in transcript order, so equal timestamps do not signal duplicates.

Oksana should keep the order that the endpoint returns and drop her own sort. A page boundary can also fall between the messages of one call, so her viewer should append the next page before treating a call's group of messages as complete.